Warnings about older servers and SSH methods in Claude Desktop can be hidden by an administrator, with one exception. During the 24 hours before Claude may stop supporting them, a final reminder appears regardless. Release v19.39161.1, dated 2026-12-17 and also covering 19.39161.0, brought these new warnings under an existing managed setting, `disableConfigDeprecationWarnings`.